**Worked example: interleaved thinking with a manual budget, Anthropic Python SDK**

A developer gives Claude Sonnet 4.6 a calculator tool and uses manual extended thinking, the legacy mode that takes a `budget_tokens` target. To let the model think between tool calls, which is called interleaved thinking, the request must carry a beta header. In Python that means calling `client.beta.messages.create` and listing the header in `betas`.

```python
import anthropic

client = anthropic.Anthropic()

calculator_tool = {
    "name": "calculator",
    "description": "Perform arithmetic calculations.",
    "input_schema": {
        "type": "object",
        "properties": {
            "expression": {"type": "string", "description": "The math expression to evaluate."}
        },
        "required": ["expression"],
    },
}

response = client.beta.messages.create(
    model="claude-sonnet-4-6",
    max_tokens=16000,
    thinking={"type": "enabled", "budget_tokens": 10000},
    tools=[calculator_tool],
    messages=[{
        "role": "user",
        "content": "What's the total revenue if we sold 150 units of product A at $50 each?",
    }],
    betas=["interleaved-thinking-2025-05-14"],
)

for block in response.content:
    match block.type:
        case "thinking":
            print(block.thinking)
        case "tool_use":
            print(block.name, block.input)
        case "text":
            print(block.text)
```

The loop dispatches on each block's `type`. A `thinking` block is read through `block.thinking`, a `tool_use` block through `block.name` and `block.input`, and a `text` block through `block.text`.

Here the budget of 10000 sits under the `max_tokens` value of 16000, as a request without interleaving would require. Interleaving lifts that restriction. The budget then spans every thinking block in one assistant turn, meaning an entire tool-use loop, so it may be larger than `max_tokens`.

The request leaves out `tool_choice`, so the default `{"type": "auto"}` applies. The only alternative under manual extended thinking is `{"type": "none"}`.

Note that the header, though it works on Claude Sonnet 4.6, is deprecated for that model.